Before a bicycle shop's new Stripe checkout goes live, a QA tester wants to see how it behaves when things don't go smoothly, for example when a card is refused. He needs card numbers meant for trying out such cases, and he wants them quickly.

The Stripe plugin for Claude supplies them through one command:

```
/test-cards
```

The plugin's listing in the marketplace on claude.com says that `/test-cards` gives quick access to test card numbers for different scenarios, and it names declined payments, 3D Secure and fraud testing as examples. Test card references organized by scenario are one of the plugin's key features, so the tester can look for the numbers that match the case he wants to exercise, starting with declined payments.